`contact_center:read:inbox_messages:admin` is the OAuth scope that the Zoom plugin's granular scopes reference assigns to listing Zoom Contact Center inbox messages, whether for a whole account or for one inbox. Two delete scopes sit beside it and differ by one letter. The plural `contact_center:delete:inbox_messages:admin` covers the endpoints "Delete an inbox's messages" and "Delete inbox messages". The singular `contact_center:delete:inbox_message:admin` covers "Delete an inbox message".